The `suspicious.note` text on a hillclimb variant affects presentation only. In `report.html`, the eval report built by the Claude API skill's tooling from a schema v2 state, a variant carrying this note gets a WARNING badge, and hovering over the badge reveals the note. Nothing is filtered out as a result: the flagged variant keeps its place in every table and chart, next to the baseline and the other variants.